A research assistant has loaded a report into a searchable store and converted her question into a vector. She now wants the two best-matching passages on screen, with a short preview of each and a number showing how close the match is.

The last step of the retrieval-augmented generation (RAG) flow in the Claude Academy course "Claude with Google Cloud's Vertex AI" does this in Python. Here `store` is the course's custom `VectorIndex`, and `user_embedding` is the embedding (numerical vector) of the question:

```python
results = store.search(user_embedding, 2)

for doc, distance in results:
    print(distance, "\n", doc["content"][0:200], "\n")
```

The second argument, `2`, asks for the two most similar chunks. Each result is a pair made of the stored document and its cosine distance score, where lower means more similar. The slice `[0:200]` limits the preview to the first 200 characters.